A report that a part failed means little unless it names what the part failed against: a specific dimension, a spec, a standard clause or a customer requirement. The claude-for-manufacturing plugin in Anthropic's claude-plugins-official repository goes further and holds that a nonconformance report lacking such a citation does not count as an NCR at all. Enforcement is built into the handoff between skills. When the cited requirement is missing, the consumer, `root-cause-capa`, stops and refers back to the producer, `ncr-writeup`. The rule is written in the plugin's NCR contract.